`store.search(user_embedding, 2)` is the call behind step 5 of the retrieval-augmented generation (RAG) implementation in Claude Academy's "Building with the Claude API" course. Here `store` is the course's vector store and `user_embedding` is the user's question converted to numbers. The call returns the two most relevant chunks along with their cosine distances, which the Python code reads as `doc, distance` pairs:

```python
results = store.search(user_embedding, 2)

for doc, distance in results:
    print(distance, "\n", doc["content"][0:200], "\n")
```